**I use server-side refusal fallbacks (beta `server-side-fallback-2026-07-01`) with Claude in a Rust tool loop. Can I run every tool call in the response and append the whole message to the conversation as usual?**

Not before you clean it up. Look in `message.content` for the `fallback` block, identified by this check:

```rust
block.kind() == "fallback"
```

Any thinking blocks and tool calls that appear ahead of that block were produced by the model that refused. Remove them from `message.content` first, and only then call `tool_uses()` or pass the message to `add_message()`. Leave the `fallback` block itself in place.

This applies to responses from `client.beta().messages().create(...)` when the request set `.fallbacks(BetaFallbacksParam::Default)` in the Claude API's Rust SDK, which is in beta.